Unaccepted Platform Zero Data Retention terms, or an organization that isn't set to **Customer use**, are what a Claude Platform vendor looks for when it can't create a zero data retention (ZDR) enrollment link for a customer's user profile despite a correct profile ID. A few minutes may pass before access takes effect, and the account team handles a failure that persists. The error that calls for these checks is a `404`.